**Paths for token usage and spend on Anthropic's legacy reporting API? And what auth?**

The legacy Usage and Cost API has one endpoint for each. Usage comes from `/v1/organizations/usage_report/messages`, and cost comes from `/v1/organizations/cost_report`. Both belong to the Admin API, so both require Admin API credentials. This cURL request gets seven days of usage in daily buckets with an Admin API key:

```bash
curl "https://api.anthropic.com/v1/organizations/usage_report/messages?\
starting_at=2025-01-08T00:00:00Z&\
ending_at=2025-01-15T00:00:00Z&\
bucket_width=1d" \
  -H "anthropic-version: 2026-10-21" \
  -H "x-api-key: $ANTHROPIC_ADMIN_KEY"
```

The endpoints are supported for Claude Console organizations. If this is a new integration, Anthropic points you to the Usage and Cost Analytics API (beta) instead.